Lucía, a corporate development analyst, wants to sort the acquired company's agreements by yearly value and also see the date on which each counterparty gave its approval. She asks the legal team whether one list holds both.

In the CSV export of the integration-management skill from Anthropic's corporate-legal plugin, those fields sit in different lists. The consents columns are:

```
id, counterparty, contract_type, required_consent, pa_deadline, status, assigned_to, obtained_date, notes
```

The contracts columns are:

```
id, name, counterparty, contract_type, annual_value, assignment_mechanism, tier, required_consent, pa_deadline, status, assigned_to, notes
```

Only consents rows have `obtained_date`. Only contracts rows have `name`, `annual_value`, `assignment_mechanism` and `tier`. In `pa_deadline`, PA means purchase agreement. Lucía therefore needs both lists, which the default all-sections run of `/corporate-legal:integration-management --export` includes.